A startup founder already uses the `gcloud` command-line tool on her laptop. She wants to watch her booking agent's session as it runs and has been pasting tokens into a text file by hand before each call.

The example request for the beta Claude Managed Agents Stream Events endpoint on Google Cloud (Anthropic managed) removes that step. It authenticates with a Google Cloud access token, which the shell fetches inside the `Authorization` header:

```bash
curl https://claude.googleapis.com/v1/projects/$ANTHROPIC_GOOGLE_CLOUD_PROJECT/locations/global/workspaces/$ANTHROPIC_GOOGLE_CLOUD_WORKSPACE_ID/invoke/v1/sessions/$SESSION_ID/events/stream \
    -H 'anthropic-version: 2026-10-21' \
    -H 'anthropic-beta: managed-agents-2026-04-01' \
    -H "Authorization: Bearer $(gcloud auth application-default print-access-token)"
```

The `$(...)` part runs `gcloud auth application-default print-access-token` and inserts its output after `Bearer`. The header name matches the Claude API example, but the value differs: that example sends `$ANTHROPIC_API_KEY`, while this one sends the Google Cloud token.